Years of sightings sit in a birdwatcher's account on a life-list site. She adds the site's connector in Claude, her Claude email matches that old account, and the site asks her to log in first. She enters her husband's credentials by mistake. Which account gets tied to her Claude identity?

Neither, at that point. In connector sign-up with Claude, a beta service, an email address can match an existing account that needs a login before linking. Your server keeps the authorization request that Claude sent and asks for a new login. If she logs in to the matching account, link it and continue at your permission screen, where she allows Claude access. If she logs in to any other account, don't link it.

Compare the account that just logged in with the account that the email matched, and link only when they're the same.